**My saved Claude Code config has fullscreen on. Is there an environment variable that overrides it so I get the classic renderer?**

Yes, use `CLAUDE_CODE_DISABLE_ALTERNATE_SCREEN=1`. It forces Claude Code's classic renderer no matter what the saved `tui` setting says. The `tui` setting is the stored choice that `/tui fullscreen` and `/tui default` write, and it selects between the classic renderer and fullscreen rendering, which is a research preview.

```bash
CLAUDE_CODE_DISABLE_ALTERNATE_SCREEN=1 claude
```

The override has one limit. Background sessions that you open from agent view or with `claude attach` always use fullscreen rendering, so the variable has no effect on them.